**Q: Our requests use deferred tool loading and fine-grained tool streaming next to Claude computer use. Do both settings survive the upgrade to `computer_toolset_20260801` as written?**

Neither does; each one moves.

`defer_loading` leaves the toolset entry and goes into `configs`. Give it the same value on every enabled member (each enabled action, such as `screenshot` or `type`).

The `fine-grained-tool-streaming-2025-05-14` beta header can't accompany the toolset: a request with both returns a 400 error. Drop the header and set `eager_input_streaming: true` on each user-defined tool that needs fine-grained streaming.

Watch the second change closely. If you remove the header but forget the field, fine-grained streaming simply turns off for those tools, and no error tells you so.